**Getting one field out of an `ant` response with no quotes around it**

Quote marks get in the way when a later command needs a plain ID. After creating an agent (a beta resource) with the `ant` CLI for the Claude API, a script usually wants only the new ID, not the whole JSON response. Two steps solve this: select the single field, then drop its JSON quotes. Selection is the job of `--transform`, which takes a GJSON path, and unquoting is the job of `--raw-output`.

```bash
AGENT_ID=$(ant beta:agents create --name "My Agent" \
  --model '{id: claude-opus-5-6}' --transform id --raw-output)
```